# How to fetch every external key config with curl

This procedure collects all external key configs of an organization from the Claude API's beta List External Keys endpoint, using an API key stored in `ANTHROPIC_API_KEY`.

**1. Make the first request.** The API key travels as a bearer token in the `Authorization` header:

```bash
curl https://api.anthropic.com/v1/organizations/external_keys \
    -H 'anthropic-version: 2026-10-21' \
    -H "Authorization: Bearer $ANTHROPIC_API_KEY"
```

**2. Choose a page size.** Without a `limit` query parameter, a page holds up to 20 results. Any value from 1 through 100 is allowed, so `limit=100` needs the fewest round trips:

```bash
curl "https://api.anthropic.com/v1/organizations/external_keys?limit=100" \
    -H 'anthropic-version: 2026-10-21' \
    -H "Authorization: Bearer $ANTHROPIC_API_KEY"
```

**3. Read the two response members.** The configs are in `data`, an array of `BetaExternalKey` objects. Beside it is `next_page`, which is a string or null.

**4. Follow the cursor.** When `next_page` is a string, send it back as the `page` query parameter. The cursor is opaque, meaning that its contents are not intended for interpretation, so copy it exactly. Here it has been saved in `CURSOR`:

```bash
curl -G https://api.anthropic.com/v1/organizations/external_keys \
    --data-urlencode "limit=100" \
    --data-urlencode "page=$CURSOR" \
    -H 'anthropic-version: 2026-10-21' \
    -H "Authorization: Bearer $ANTHROPIC_API_KEY"
```

**5. Stop at null.** Repeat step 4 with each new cursor, appending each `data` array to the collected list. A null `next_page` signals that no more results exist.